**Where in the SDK do I pass the resume setting? And once it's on, does my tool loop keep going by itself?**

Use the Claude SDK's beta Messages methods, which accept a `resumption` parameter. Resumable Messages is a beta feature (header `resumption-2026-10-08`) that lets a turn pause and be continued with a token. In the request it looks like this:

```json
"resumption": {"type": "enabled"}
```

Whether the loop continues depends on automatic resuming, the mode in which the SDK resumes paused turns itself. Without it, a tool runner (the SDK helper that drives tool calls) stops when the turn hits `max_tokens` or the server timeout, and resuming is left to you. With automatic resuming, the tool runner resumes the turn for you.